Step 9.7, "Towing and rental", of the made-up Acme Insurance desk settlement procedure gives no towing formula of its own and instead points to section 3.9 of the same manual. It also states that the deductible does not apply to towing or to rental. The manual is the policy text that the desk assistant follows in desk_agent, the eval behind the latency cookbook in anthropics/claude-cookbooks.